**My teammate's error reads "Remote Control is not yet enabled for your account," but mine says "Remote Control isn't enabled for this account." Are these different problems?**

They may be the same one under two wordings. Before Claude Code v2.1.239, the message "Remote Control isn't enabled for this account" read "Remote Control is not yet enabled for your account". It means the availability check for the signed-in account came back off, usually from outdated cached entitlements. The fix is `claude auth logout`, then `claude auth login`, plus an update if the version is old.

One exception applies: on versions before 2.1.154, the older wording also appeared when an environment variable that turns off feature-flag evaluation was set.